Chat and Chat + Claude Code are two seat types that some existing usage-based Claude Enterprise organizations currently have. An organization can tell whether it is in this group by checking for those names in Organization settings > Members. The two seat types and their pricing remain in place until the organization's next contract renewal. Continuing with this billing model past that renewal isn't possible.